`sources` (C# and Go: `Sources`) names the level behind each setting's value and is always included in Claude Tag API channel and workspace objects (beta, Claude Enterprise organizations only). Leaving instructions aside, its content depends on the kind of read. A stored-values read gives the channel or workspace itself for a setting that's set and `null` for one that isn't. A read of what applies after inheritance gives the level that sets the value, or `{"type": "default"}` if no level does.